**Join order for `instructions`**

`instructions` in the Claude Tag API (beta, Claude Enterprise only) is standing guidance that Claude reads in every session. A channel's text is added to broader text and doesn't replace it. Levels are joined broadest first, with a blank line between them:

```text
Slack defaults text

Workspace text

Channel text
```

The organization's Slack defaults therefore lead, and the channel's own text comes last.